Orchestration patterns and exact path names come from different places in the rest-api skill of the Zoom plugin, part of Anthropic's knowledge-work-plugins GitHub repository. Patterns are in `../examples/`, which should not be treated as canonical for paths. For discovering Zoom Quality Management API endpoints and taking inventory of them, the skill has a file whose methods and paths, by its own account, are generated from the `paths` object of the official Zoom API Hub: `quality-management.md`.